Query mapping, in the spatial transcriptomics reference of the scvi-tools skill (Bio-Research plugin, anthropics/knowledge-work-plugins), transfers a trained resolVI model to new spatial data. resolVI is the spatial gene expression model in `scvi.external`. The new sample is loaded with scanpy's `sc.read_visium`, and its `X` matrix is copied into `layers["counts"]`. Next comes `prepare_query_anndata`, followed by `load_query_data`, which returns the query model. Both calls pass the trained model as `reference_model`.

```python
query_adata = sc.read_visium("new_sample/")
query_adata.layers["counts"] = query_adata.X.copy()

model.prepare_query_anndata(query_adata, reference_model=model)
query_model = model.load_query_data(query_adata, reference_model=model)
```